`client.beta.organization.claude_tag.bundles.repositories.update` in the Python SDK adds a GitHub repository to a Claude Tag Bundle when you pass all current entries of a list along with the new one. It is part of the Claude Tag API (beta, Claude Enterprise only). Here the write access list held `acme-labs/*` and `acme/api`, and the call adds `acme/web`. The response holds both lists.

```python
client = anthropic.Anthropic()

result = client.beta.organization.claude_tag.bundles.repositories.update(
    "capp_011CZkZjLP1cWxj5EtMmdgbq",
    repositories=["acme-labs/*", "acme/api", "acme/web"],
)
```